**No reminder once the agent stops calling tools**

After Claude returns a response that didn't stop for a tool call, Anthropic's Python loop for reminding a quiet agent adds neither tool results nor a nudge. It simply ends. While tool calls continue, the order is fixed: the user message holding the tool results comes first, and the turn-scoped reminder (a beta system message with `"clear_at": "next_user_message"`) is appended behind it. The check that separates the two paths runs before either append and reads `stop_reason`:

```python
if response.stop_reason != "tool_use":
    break
messages.append({"role": "user", "content": results})  # any reminder comes after this
```